**Avoiding skill reloads across Claude API requests**

Reloading the same skills for a follow-up request can be avoided, which helps optimize tokens. For example, a Python program that makes one spreadsheet with Anthropic's `xlsx` skill and then asks for another can reuse the container from the first call. The token tips in the Claude Cookbook's Skills introduction (October 2025, Skills beta) name the value to take from the earlier response for this purpose: `container.id`.